# Decision guide: which Claude Code version has the feature you need?

Use this guide to find the release of Claude Code, Anthropic's terminal coding tool, that introduced a given capability for plugins, skills, MCP servers or background agents.

**To see how much fanned-out work is finished, look to 2.1.161.** Rows in `claude agents` show `done/total` before the detail, and peek displays the item that has been running longest.

**To learn what a waiting session is blocked on, you need 2.1.162.** The output of `claude agents --json` includes `waitingFor`, which names the blocker, such as a permission prompt.

**For each of the following, the release is 2.1.163:**

- *Listing installed plugins.* The `/plugin list` command does this, and `--enabled` or `--disabled` narrows the result.
- *Reusing a `/btw` answer elsewhere.* The "c to copy" shortcut sends the raw markdown answer to the clipboard and preserves its formatting when pasted.
- *Writing a dollar sign before a digit in a skill.* Command bodies accept `\$` as an escape for a literal `$` in that position.
- *Matching session IDs on resume.* With `--resume`, a stdio MCP server gets the same `CLAUDE_CODE_SESSION_ID` as hooks and Bash.
- *Opening a background session right after an update.* Background agent sessions pick up the new Claude Code version in the background, which removes the wait for a cold restart.
- *Knowing where a dispatched session starts.* Dispatching from the state-grouped view of `claude agents` uses the directory that the agent view was opened from.